`slack_grid_channel` is the setting source type (`BetaClaudeTagSlackGridChannelSettingSource`) that the beta Claude Tag API uses for channels in a Slack Enterprise Grid. Seen in a channel's `sources` object, which records where each setting's value originates, it means the value comes from the addressed channel as set up under another workspace of its Grid. Its `slack` field holds Slack's own identifiers, `channel_id` and `workspace_id`, for the channel under that other workspace. A channel shared across the Grid has the same Slack channel identifier in every workspace that sees it.